**Q: I put `effortLevel` at the top of my Claude Code user settings so that every model would use it, but Opus 5.5 pays no attention. Did I get the syntax wrong?**

The location is the likely cause. In the user settings file, Claude Code ignores a top-level `effortLevel` key for Opus 5.5, Sonnet 5.5, Haiku 5.5, Fable 5.2 and newer models.

To give every model one default effort level, which controls how much Claude reasons, put the top-level key in project, local or managed settings, or in the settings you pass with the `--settings` flag:

```json
{
  "effortLevel": "high"
}
```

Settings still rank below the `CLAUDE_CODE_EFFORT_LEVEL` environment variable, a level picked in the session, and the `--effort` launch flag.